**Claude Science's pharmacology, metabolomics and neuroscience skills**

Claude Science, Anthropic's agentic research app, ships pre-built Python skills. When one is enabled, Claude can write and run a query against a major open scientific database in response to a plain-language question. The catalog is grouped by the kind of question each skill answers, and three of its groups hold two skills each.

Pharmacology and safety questions go to `clinpgx-database` and `fda-database`. The first draws on ClinPGx (PharmGKB) and answers pharmacogenomic questions about gene–drug interactions, CPIC dosing guidelines or allele function. The second searches openFDA, which covers adverse event reports, recalls, drug labels, device 510(k)/PMA records and UNII identifiers.

Metabolomics divides between individual metabolites and whole studies. With `hmdb-database`, Claude looks up any of 220K+ human metabolites in the Human Metabolome Database, including their properties, biomarker associations, NMR/MS spectra and pathway membership. With `metabolomics-workbench-database`, it searches 4,200+ public studies in Metabolomics Workbench, searches RefMet nomenclature or runs m/z lookups.

In neuroscience, one skill handles neuron shape and the other handles imaging and recording datasets. `neuromorpho-database` retrieves neuron morphology reconstructions and morphometrics from NeuroMorpho.Org by species, brain region or cell type. `openneuro-database` finds and pulls BIDS-formatted MRI, fMRI, EEG, MEG or PET datasets from OpenNeuro.

These entries are not a closed list. Anthropic calls the catalog "opinionated but open", and it names three ways for a lab to add to it. A lab can save any working pipeline as a reusable skill, build a custom specialist for its own methods from inside any session, or wrap an internal API once so that every future session inherits it.